A high school physics teacher on Claude's Free plan wants to make slides for next week's unit. He has also wondered whether Claude could produce a short animated explanation of wave motion, or a live view of class results.

One Anthropic announcement, "Build live dashboards and animate explainers with Claude," bears on each of these wishes. Docs, Slides, and Design came out of beta and are on every Claude plan, including Free, so he can use Slides on the plan he has.

The same announcement released two new features in beta. Claude Dashboards is for building live dashboards, and Claude Motion is for animating explainers. These two are beta features, while the statement about every plan, Free included, applies to Docs, Slides, and Design.